**Some people on our Enterprise plan have Standard seats with Cowork but no Claude Code. I believe they can direct-message Claude in Claude Tag now. Is that so?**

Yes. The Claude Code 2.1.285 release notes list, for Claude Tag, direct messages with Claude for members on an Enterprise plan who hold a Standard or Usage-Based Chat seat and also have Cowork. A seat that includes Claude Code is no longer required. Both parts of the condition apply: the member needs one of those two seat types on an Enterprise plan, and the member also needs Cowork.